**Q: I just installed Claude Code and launched it for the first time. It printed an error about Anthropic services and quit before I could even log in. Did I miss a step?**

The exit comes from a connectivity check. During first-run setup, before it shows the sign-in step, Claude Code tests whether it can reach two hosts: `api.anthropic.com` and `platform.claude.com`. If either check fails, it prints the reason and exits, with output such as:

```text
Unable to connect to Anthropic services
Failed to connect to api.anthropic.com: ECONNREFUSED
```

Both hosts must be reachable, so a failure on just one stops setup. Read the reason line to see which host failed and how. Some gateway login configurations make Claude Code skip this check.